**Q: `hour: int` on my MCP tool accepted 99. I thought type hints handled validation?**

Type hints in the MCP Python SDK check only types, and 99 is a valid integer. To enforce a range, wrap the type in `Annotated` and add a `Field`. Import `Annotated` from `typing` and `Field` from `pydantic`:

```python
from typing import Annotated
from pydantic import Field

@mcp.tool(annotations=ToolAnnotations(read_only_hint=True))
async def find_available_rooms(
    day: date, hour: Annotated[int, Field(ge=0, le=23)], people: int = 1
) -> dict[str, Any]:
    """Find rooms that are available for one hour and seat enough people."""
```

The `ge` value is the minimum and the `le` value is the maximum, so this tool accepts only hours 0 to 23. Validating inputs is one of four protections that the MCP specification requires of every server, alongside access control, rate limiting and output sanitizing.